# Tracing two requests through a DOCX Agent Skill

Consider an Agent Skill for Word documents whose `SKILL.md` instructions use the conditional workflow pattern: they lead Claude through a decision point by first establishing the type of task and then routing to the matching branch. Here is how the instructions treat two requests.

## Request A: "Write a new project brief as a Word file."

The first step asks whether the work creates new content or edits existing content. This request creates, so the creation workflow applies: use the docx-js library, build the document from scratch and export to .docx format.

## Request B: "Change the second heading in this existing brief."

This one edits, so the route is different: unpack the existing document, modify the XML directly, validate after each change and repack when complete. Written out with scripts, the editing process is a feedback loop (run a validator, fix errors, repeat):

1. Edit `word/document.xml`.
2. Validate immediately with `python ooxml/scripts/validate.py unpacked_dir/`.
3. Suppose the validator reports a failure. The instructions call for reviewing the error message carefully, fixing the XML and running the same command again.
4. Once validation passes, and only then, rebuild with `python ooxml/scripts/pack.py unpacked_dir/ output.docx`.
5. Test the output document.

Step 4 acts as a gate, which the Skill can state in bold as "Only proceed when validation passes". Since the check follows the edit directly, an error is caught early, before the document is rebuilt. Loops of this kind greatly improve the quality of a Skill's output.